**The organization-level feature toggle in Claude Enterprise**

A feature's organization-level toggle in Claude Enterprise works as a main switch. If it is off, no one in the organization can access the feature, whatever their role. If it is on, custom roles, the sets of permissions assigned to groups of members, control who gets access underneath it. The toggle therefore has to be on even when only some members should have the feature. Enabling features at the organization level requires the Owner role.